**In the content moderation cookbook, Claude makes the final approve-or-reject call, right?**

It doesn't. In the architecture of Anthropic's "Content policy enforcement with Claude" cookbook, Claude runs in exactly two places, the compiler and the extractor, and neither one decides the verdict. During authoring, the compiler turns policy prose into a validated, versioned ruleset. At runtime, the extractor pulls typed fields out of each submission. A pure-function rule engine then applies the ruleset to those fields, and the engine is the component that produces the verdict.